**`attested_completed`, `attested_accepted_risk`, `failed_check_accepted_risk`**

These `status` values from the Compliance API's Security posture endpoint each have a counterpart in the `status` of an attestation activity, for as long as the attestation is in effect.

| Response `status` | Activity `status` |
| --- | --- |
| `attested_completed` | `completed` |
| `attested_accepted_risk` | `accepted_risk` |
| `failed_check_accepted_risk` | `accepted_risk` |

The activity value `control_failed` is absent from the table because no response value corresponds to it.